Before delegating supplier setup to Claude, a finance analyst named Kwame drafted a twenty-line script: open this file, copy that cell, then switch to the template. Writing it took nearly as long as doing the job.

In Cowork, the workspace in Claude that handles local files and browser work, the prompt should describe the end state instead. Claude plans the steps from that description, and where parts of the workflow are independent it runs them in parallel. Kwame's prompt can be as brief as this:

```
I need to onboard several vendors.
For each new vendor:
- Create NDAs and MSAs from the templates
- Fill out an onboarding form
- Afterwards, add all information to the vendor tracker spreadsheet
Organize all the new documents on my desktop.
```

He states the outcomes he needs, and Claude works out how to reach them.